# Five habits to drop when streaming Claude responses in PHP

Each habit below causes trouble or wasted work with the Anthropic PHP SDK's streaming interface to the Claude API. `MessageAccumulator` (namespace `Anthropic\Lib\Streaming`) is the helper that collects stream events into a final message.

**Concatenating deltas to rebuild the reply.** Deltas are the content fragments carried by events. Stitching them together is work the accumulator already does, and its message also includes the stop reason, usage and parsed tool input.

**Assuming that a finished loop means a finished message.** A stream may stop before the message is whole. Put the guard ahead of the read:

```php
if (!$accumulator->isComplete()) {
    throw new RuntimeException('The stream ended early');
}

$message = $accumulator->message();
```

**Running a tool on whatever input arrives.** Tool input is reachable at two moments. During the stream, each `InputJSONDelta` exposes a raw fragment as `$event->delta->partialJSON`, which suits a live display. Afterward, the accumulated message holds the parsed form. Invalid JSON leaves the parsed form empty, so validation has to come before execution.

**Calling `parsedOutput()` after accumulation.** On a message assembled by the accumulator, this method yields `null`. When the reply should become a `StructuredOutputModel` subclass, such as a class named `Person`, decode the text block (`$block` here) and build the object yourself:

```php
$person = Person::fromArray(json_decode($block->text, true));
```

**Hunting for a typo after `Unknown named parameter $model`.** The error points at the SDK version. Releases v0.4.0 and earlier do not accept named arguments, and streaming code written with them needs v0.5.0 or later. Running `composer require "anthropic-ai/sdk"` brings the package up to date.